**When MCP servers stop loading partway through a Claude Code session**

MCP servers that quit loading in the middle of a Claude Code session may have been affected by an administrator's action, and Claude Code displays a message that says why. The case this message covers is an administrator adding `managed-mcp.json` while the session is open. The explanation was new in Claude Code 2.1.326, released November 16, 2026.